No approval step stands between you and a new version of a Claude plugin installed from a marketplace or the directory. Your account gets the version on its own after it syncs from the plugin's source. If a website newly added to a plugin fails after such an update, and the plugin is one of the Claude Science plugins, the site may need to be allowed first. The update itself is delivered either way.